An organization that already handles authentication, billing and governance through Azure can keep those arrangements when it builds with Anthropic's models. Production applications and enterprise agents can be built with Claude under the same Azure controls that the organization has in place. The route for doing this is Claude in Microsoft Foundry, where Claude has reached general availability.